The balance sheet reference format in the `financial-statements` skill (finance plugin, Anthropic's knowledge-work-plugins repository) divides assets into five current lines and six non-current lines. Current assets begin with cash and cash equivalents, and non-current assets begin with property and equipment, net. The asset side is laid out as follows:

```
ASSETS
Current Assets
  Cash and cash equivalents
  Short-term investments
  Accounts receivable, net
  Inventory
  Prepaid expenses and other current assets
Total Current Assets

Non-Current Assets
  Property and equipment, net
  Operating lease right-of-use assets
  Goodwill
  Intangible assets, net
  Long-term investments
  Other non-current assets
Total Non-Current Assets

TOTAL ASSETS
```